**Processing Zoom webhook events: duplicates, ordering and gaps**

The partner-built Zoom plugin in the GitHub repository anthropics/knowledge-work-plugins includes a guide titled "Meeting + Webhooks + OAuth Refresh Orchestration", filed as a reference under its `general` skill. The guide describes one system that creates a Zoom meeting, processes webhook updates about it and refreshes OAuth tokens safely. In that design, a component called `WebhookIngress` validates incoming requests and enqueues each event, and a `ProjectionWorker` applies the queued events to the app's stored meeting state. Three rules govern event processing.

The first rule concerns repetition. Event processing should apply an idempotency key, a value that lets the system recognize work it has already done, so that duplicate state updates are avoided. The key appears early in the guide's minimal flow: after `POST /v2/users/{userId}/meetings` succeeds, the app persists the meeting together with an idempotency key.

Ordering is the subject of the second rule. The processor should accept events that arrive out of order. To keep the stored state correct anyway, it keeps a `last_event_ts` value and rejects stale writes when necessary. A late-arriving older event is therefore received without complaint, while its write can be refused if it would overwrite newer information.

The third rule covers the case where webhooks alone fall short. The guide recommends adding a reconciliation worker, a process that polls the meeting status through Zoom's REST API. Its polling is tied to a condition: it applies if webhook lag or failures are detected.

Each rule answers a separate failure. The idempotency key handles the same update being applied twice, `last_event_ts` handles events showing up in the wrong sequence, and the reconciliation worker handles webhooks that are delayed or failing.